**I abort my query but the process I spawned keeps running. I'm using a custom `spawnClaudeCodeProcess` function in the TypeScript Agent SDK. What am I missing?**

Check whether you forward the abort signal. The `SpawnOptions` object that the SDK passes to your spawn function includes a field named `signal`, which is an `AbortSignal`. Hand that field to Node's `spawn()` as its `signal` option, and the process stops after you abort the query.

There is an extra step when Claude Code runs inside a VM or container. In that setup, tear down the VM or container yourself, and do it on either of two events: when the `signal` fires, or when the process exits.